Code that checks whether a Claude API key has been disabled looks for the value `"inactive"`. There is no `"disabled"` value: the other three possibilities are `"active"`, `"archived"` and `"expired"`. All four belong to the `status` field of the `BetaAPIKey` object, which the Disable API Key endpoint in the beta organization API returns when it turns a key off.